**`chunk_text` and its `chunk_size` default (Python)**

`chunk_text` takes a string and returns a list of consecutive slices, each at most `chunk_size` characters long. The default value of `chunk_size` is 20000. Because `range` advances by exactly `chunk_size`, every slice begins where the previous one ended, so no text appears in two chunks. Anthropic's legal meta-summarization example uses the helper to prepare a document whose chunks Claude summarizes one at a time before the summaries are merged.

```python
def chunk_text(text, chunk_size=20000):
    return [text[i : i + chunk_size] for i in range(0, len(text), chunk_size)]
```